**Q: How do I get the session health check in the issue poller to pass its AWS calls? This is the re:Invent 2025 coding agent demo.**

A: Make the job assume a role. In the archived repository anthropics/riv2025-long-horizon-coding-agent-demo, LEARNINGS.md says to add `role-to-assume` to the credentials step of the `check-session-health` job in `issue-poller.yml`, which had been running on direct IAM user credentials:

```yaml
- name: Configure AWS credentials
  uses: aws-actions/configure-aws-credentials@v4
  with:
    aws-access-key-id: ${{ secrets.AWS_ACCESS_KEY_ID }}
    aws-secret-access-key: ${{ secrets.AWS_SECRET_ACCESS_KEY }}
    aws-region: <REGION>
    role-to-assume: ${{ secrets.AWS_AGENTCORE_ROLE_ARN }}
    role-duration-seconds: 900
```

Replace `<REGION>` with your target AWS region. The role ARN comes from the `AWS_AGENTCORE_ROLE_ARN` secret, and the duration is set to 900 seconds. One more condition applies: the assumed role must have the `cloudwatch:GetMetricStatistics` and `ssm:GetParameter` permissions.